**Archiving an SSH session in Claude Desktop**

Archiving is how you release the memory that a finished SSH session still holds on its remote machine. An SSH session runs Claude Code on a remote machine, such as a dev box or cloud VM, while you work in Claude Desktop. Archive it while Desktop is connected to that machine. Archiving while connected also stops any task still running in the session. The **Archive inactive sessions** setting has Desktop archive old sessions for you.